The **Security Guidance** plugin in Claude Tag reviews the code Claude writes from Slack, flags vulnerabilities, and suggests fixes, but it is not a gate. A commit or push goes ahead whether or not the plugin found something. For that reason, a team that requires review before code merges enforces the rule in the repository, using its branch protection and required checks. The plugin supplies findings that Claude addresses or reports in the thread, and the repository settings decide whether a merge can happen.